**`.claude/skills/xlsx/`**

`.claude/skills/xlsx/` is the directory where the xlsx skill's files are stored for the Excel demo agent in anthropics/claude-agent-sdk-demos. The path is relative to the agent folder, `excel-demo/agent`. The agent has access to this skill and uses it to work with spreadsheets. One of the files in the directory is `recalc.py`, a script that recalculates formulas with LibreOffice.